**Anthropic flagged a message for our organization to review. How do I pull up what was actually sent and returned?**

Call the Claude API's beta Get Review Item endpoint with the item's ID. It returns a message that Anthropic flagged for your organization to review, including both its request and its response:

```
GET /v1/compliance/review/items/{item_id}
```

One condition applies. If the message was recorded with a user profile, send that profile's ID in the `anthropic-user-profile-id` header. A user profile is how you register one of your end customers and get an ID to send on the requests you make for them.